Ravi pointed his company's Claude Code sign-in service at `https://example.okta.com`. When he inspects the token Okta returns, the user's email address and team memberships are missing.

That URL form is the Okta org authorization server, and with it the id_token can omit `email` and `groups`. Claude apps gateway can read those claims from the userinfo endpoint instead. When `oidc.issuer` is the org authorization server, Ravi sets `oidc.userinfo_fallback: true` in `gateway.yaml`.

Groups take two more changes. On the gateway, he sets `oidc.scopes: [openid, profile, email, offline_access, groups]`. In Okta, he allows his groups in the app's groups claim filter.

These steps are specific to the org authorization server. With an Okta custom authorization server, such as `https://example.okta.com/oauth2/default`, he would configure that server to return `email` and optionally `groups` in the id_token.